**I'm new to administering Claude Tag. Where do I click to connect Amplitude by logging in rather than pasting keys?**

Start at **Organization settings > Claude Tag > Claude's connectors**. Click **Add** and pick **Amplitude** from the list. The dialog offers two ways for Claude to authenticate, and **Paste an API key** is selected to begin with, so switch to **Sign in to Amplitude as Claude**. Clicking **Continue to Amplitude** then opens the connect form for the sign-in route. Have a dedicated Amplitude user ready before you go further, because you shouldn't sign in with your own account. This route also works only for organizations in Amplitude's US data center.